**Where the plugin's ID is now, and where it will move**

A developer looking for a plugin's actual ID in the Claude API's plugin analytics finds it today in `organization_plugin_id`, which is the ID of the organization's own matching plugin. That ID is set to move to another field in a future API version. For now, the destination field only repeats `qualified_plugin_name`, the plugin-and-marketplace string, so its meaning will differ between versions. The field in question is `plugin_id` in Get Plugin Usage rows (`/v1/organizations/analytics/plugins`).